Visitors to a garden center's website mostly ask its chat agent when to plant tomatoes, which needs no tools. Only a few upload a yard plan that requires work in a sandbox. The operator sees sandboxes starting for sessions that never touch them.

`scheduler.sandbox_claim` on a self-hosted Claude Managed Agents server sets the point at which a worker can start a session's sandbox. It takes two values:

- `immediate`, the default, permits the start as soon as the session is created, which gives the first tool call the shortest wait.
- `tool_call` holds off until the session's first tool call that needs the sandbox, so a session with no such call uses no sandbox.

For this traffic, `tool_call` fits, and the cost is a longer wait on the first sandbox tool call. The environment variable is `CMA_SCHEDULER__SANDBOX_CLAIM`. A server restart applies the edited YAML settings file.